**Why Claude Code asks about MCP servers that a project already approved**

A prompt to connect an MCP server can appear even though the project's own settings mark that server as approved. This happens when your workspace trust covers just a parent folder and you open an interactive Claude Code terminal session in one of its subfolders, outside git. Claude Code disregards approvals that the project granted itself and requests yours first. The rule covers the servers listed in the project's `.mcp.json`.